Stadium groundskeepers log irrigation and turf repairs through an internal Model Context Protocol (MCP) server. The venue's developers write TypeScript, Go and Java, and are choosing a language for the process that will relay an agent's tool calls to that server.

In Claude Managed Agents (beta), that process is a self-hosted worker built on `EnvironmentWorker`, which only the Python, TypeScript and Go SDKs include. Java drops out for this step.

A TypeScript worker converts the server's tools with `mcpTools()` and registers them alongside `betaAgentToolset20260401()`, the built-in toolset. A Go worker converts them with `mcp.NewBetaTools()` and registers them alongside `agenttoolset.BetaAgentToolset20260401()`. In either language, the worker connects to the MCP server at startup and keeps one session open for its whole life.